To end up with Claude's reply as one plain string after a non-streaming Messages API call in Python, join the text blocks of the response and skip any block of another type. The Claude Cookbook's ElevenLabs voice assistant notebook does this with the `message` object that `anthropic_client.messages.create` returns for `claude-haiku-5-5`. The filter is `b.type == "text"`, applied while looping over `message.content`:

```python
reply = "".join(b.text for b in message.content if b.type == "text")
```